An analyst at a small agency gets an email from a client who runs a dental chain: the conversion count in Google Ads doesn't match the one in their GA4 analytics reports, and the client wants to know why.

The Claude marketplace plugin Attribution PPC & Organic - Automations.app includes a skill for this job, named `attribution-ads-ga4`. Its description says to use it when Google Ads versus GA4 is the primary task, which matches the client's question.

The skill works by comparison. It compares the conversion action, the event, the counting method, the interaction-date and conversion-date columns, attribution eligibility, and modeled inclusion. That gives the analyst a defined list of points to check between the two systems. Like the rest of the plugin's 16 skills, `attribution-ads-ga4` is read-only. The analyst gets it by choosing "Add to Claude" on the plugin's marketplace page.